`POST /aiservices/scribe/transcribe` is the synchronous endpoint of Zoom AI Services Scribe. According to the Zoom plugin's Scribe API reference in Anthropic's knowledge-work-plugins repository, a request must include two top-level fields, and the response has four keys:

```
Required fields: file, config
Response keys:   request_id, duration_sec, model, result
```

The endpoint's summary is "Scribe (Synchronous)" and its operation ID is `createFastAsr`.